Six templates are available when Claude builds an interactive HTML playground, a single file with controls, a live preview and a copyable prompt. They cover visual design, data and queries, learning, document review, code review and codebase architecture. Their files, in that order, are `design-playground.md`, `data-explorer.md`, `concept-map.md`, `document-critique.md`, `diff-review.md` and `code-map.md`. All six are listed under `templates/` by the `playground` skill in Anthropic's claude-plugins-official repository.